**"Your admin doesn't allow" when turning off the Claude Science sandbox**

A member of a Team or Enterprise organization tries to run Claude Science code unsandboxed on a machine connected with remote control:

```bash
~/.local/bin/claude remote-control --only-plugins claude-science --dangerously-skip-sandbox
```

The command halts, and its message opens with "Your admin doesn't allow". This means the organization has blocked turning off the sandbox, so the choices are to leave it on or to ask an Owner. The block comes from this entry, which an Owner saved in **Organization settings > Claude Code > Managed settings**:

```
"remoteTools": { "allowWithoutSandbox": false }
```